**If a memory gets moved to a new path in its store, are the references I saved now stale? I assumed the ID was tied to the path.**

The ID isn't tied to the path. In the Claude API's memory stores on Amazon Bedrock, a memory is a text document at a path, but you retrieve, update, or delete it by passing its ID (`mem_...`). That ID stays the same when the memory's path changes, so saved IDs keep pointing at the same memory. For example, this request works with the same `memory_id` before and after a path change:

```
GET /anthropic/v1/memory_stores/{memory_store_id}/memories/{memory_id}
```

Keep the ID, not the path, as your reference to a memory.